A startup's lawyer, Tomás, learns that the engineering team wants to list its Model Context Protocol (MCP) server in the central community catalog. He asks which rules apply, since when, and under whose law.

His answer is the Official MCP Registry Terms of Service, which have an effective date of 2025-09-02 and are governed by the laws of the State of California. They govern access to and use of the official MCP Registry at https://registry.modelcontextprotocol.io/ or a successor location, a service that is currently in preview.

The scope includes submitting or publishing MCP servers, references to MCP servers, and data about those servers or their developers. The terms call that data "Registry Data", and they also cover related conduct. The team's planned listing therefore falls under these terms, as does simply accessing the Registry.